**How do MCP servers reach a Claude Code cloud session? There's no local terminal where I'd run `claude mcp add`.**

That depends on where the session runs. For a cloud session outside a project's threads, commit a `.mcp.json` file to your repository. This is the project-scope file that lists MCP (Model Context Protocol) servers under `mcpServers`, and a cloud session with one repository loads it.

Cloud threads inside a project work differently: they use your claude.ai connectors instead of the committed file. If you're working in a project thread, set up the service as a connector at claude.ai/customize/connectors. If you're in a single-repository cloud session outside those threads, put the server in `.mcp.json` and commit it.